A logistics company has submitted its route-summary app for approval, and a partner's engineer asks to join the trial while everyone waits. The company can add her. Its app uses Linked billing in Claude Platform OAuth (beta), where only people on the **Test users** list can link their organizations until the app is live.

Submitting moves the status to **In review**. Throughout the review, and also after a **Not approved** result, existing test users stay connected and the list remains editable, so test users can be added or removed. The engineer's Claude account email goes on the list in the **Settings** tab, followed by **Save changes**.

The outcome appears on the app's page in the Claude Console when the review ends. Anthropic usually also emails it to whoever published the app, so that colleague should watch for the message.